**One client declined EFS but still wants a Claude Fable model through our Bedrock platform. Their user profile exists. Is there an account-level step left?**

Yes. To serve Claude Fable models or Claude Opus 5.6 on Amazon Bedrock to end customers who don't use Enterprise Frontier Safeguards (EFS), set the retention mode of your platform's AWS account:

```bash
aws bedrock put-account-data-retention --mode aws_review --region us-east-1
```

That call covers `us-east-1`. Repeat it for every Region that your platform uses, changing the `--region` value each time.

The client needs no Bedrock project, and their requests carry only the user profile ID. If those requests are retained, Amazon stores and reviews them.